**Is there a way to keep track of my Signeasy contracts from inside Claude just by asking?**

Yes. Signeasy is listed as a plugin in the Claude marketplace, at claude.com/marketplace/plugins/signeasy, under the tagline "Track contract status, activity, and signers." The listing says the plugin lets you check three things using natural language: the status of a contract, recent activity, and how far signers have progressed. In practice, that means you phrase your question in ordinary words and get the information through Claude. The marketplace page has an "Add to Claude" link for adding the plugin.